**Dialogue: why the Slack sessions vanished from a filtered list**

Two engineers at a Claude Enterprise organization were comparing results from the Compliance API endpoint `GET /v1/compliance/apps/sessions/remote`, which lists remote sessions.

**Ines:** I passed Tomás's ID in `user_ids[]`. His Cowork sessions from claude.ai web and mobile came back, but the Claude Tag session he started with a Slack mention did not. Is it because we run Claude Tag on a self-hosted runner pool?

**Malik:** No. Cloud Cowork and Claude Tag sessions run in Anthropic-managed environments, Claude Tag can also run on a self-hosted pool, and the remote endpoints return all of those. Your filter is the cause. It matches the session's owning user, so once `user_ids[]` is set, every agent-owned session is excluded.

**Ines:** Tomás started it, so why doesn't he own it?

**Malik:** A session has a user owner or an agent owner, never both. A session started by a Slack mention is an example of the agent kind: `user` is `null`, and `agent_id` holds an ID with the `cagt_` prefix.

**Ines:** Then where does Tomás appear?

**Malik:** He appears in `started_by_user`, if a human starter was recorded. On a Claude Tag session that field can be `null`, so you can't count on it.

**Ines:** And on his Cowork sessions?

**Malik:** Those are user-owned. The `user` object carries his `id` and `email_address`, and both `agent_id` and `started_by_user` are `null`. If he stops being a member of an organization our key can read, `email_address` becomes `null`.

**Ines:** So for Cowork I keep the filter, with 1–10 IDs from List organization users. For agent-owned sessions I leave it off and inspect `started_by_user` myself.